Cash is tight at a small manufacturer, and the finance lead wants to know which supplier is owed the most so that he can call them first. A ready-made ranking from QuickBooks looks like the quickest route.

Trap 6 of the QuickBooks report traps file in Anthropic's Small Business plugin rules that route out. The accounts payable (AP) aging summary is not a source for anything, including a ranking, because its per-vendor totals are already net of credits. In the file's example, a vendor with USD 2.4M overdue and a USD 1.5M credit ranks at USD 911k.

For what is overdue, what is due this week, what a vendor is owed and who is owed the most, skills are told to read `qbo_accounting_get_ap_aging_detail` and total the rows themselves. Bills are totalled by due date, while credits are kept apart and reported as credits.